**Q: A colleague signed off our forward proxy change because the Claude Enterprise MCP tunnel passed its Verify checks. I'm not convinced. Who's right?**

You are. The Verify connection checks confirm that the tunnel is connected, and they can't tell you which route the connection takes. A tunnel client that has no forward proxy address simply connects directly to Anthropic, and it passes those checks anyway.

The evidence you need comes from the tunnel client's `doctor` command, which shows how the client connects to Anthropic. Run it before anyone treats the change as finished, and keep the direct route open until it passes. A client that is still going direct loses its connection when that route closes. The forward proxy here is your network's HTTP proxy, which is separate from the stack's own `mcp-proxy`.